**A thinking request that succeeds but still needs migrating**

A Claude API call can return a normal response and still rely on a deprecated setting. That is the case when a developer sends a fixed thinking budget to Claude Sonnet 4.6 or Claude Opus 4.6, as in this Python argument:

```python
thinking={"type": "enabled", "budget_tokens": 10000}
```

The setting shown is called extended thinking. Working responses are no reason to leave it in place on those two models: the recommended step is a move to adaptive thinking, where an effort level replaces the token budget.